On his office laptop, a field sales rep named Tomás keeps a live app from one of his connected tools open beside his Claude chat. On the train he opens Claude on his phone, cannot find that side-by-side layout, and wonders whether his account is broken.

Nothing is broken. Interactive connectors, which show live apps inside a Claude conversation, are available for all users on Claude, Cowork, Claude Desktop, and Claude for iOS/Android, so Tomás can use them on his phone. Some of their features have narrower reach. The side panel, full-site views, and opening or pinning interactive connectors from Claude's navigation are rolling out on the web and in Claude Desktop to accounts with the new Claude experience. They aren't available on Claude Mobile yet. To get the side panel, Tomás needs the web or Claude Desktop and an account that has the new Claude experience.